**Q: Can I turn off the thumbs up/down buttons for everyone in our Claude organization, or do I have to ask people not to click them?**

On a Claude Team or Enterprise plan, a setting handles this. Go to **Organization settings > Data and Privacy** and use the **Rate chats** setting. It disables the ability of your organization's members to submit feedback to Anthropic through the thumbs up/down button.

You need to be a Primary Owner or an Owner of the plan to change it, so ask someone with one of those roles if you hold neither. The setting matters because feedback sent with that button causes Anthropic to store the entire related conversation for up to 5 years, and Anthropic may use it to train its models.